A technician at a heart clinic scribbles a reading on a worksheet, plans to sign it tomorrow, and wonders whether the paper matters once the value is typed into the study system.

It matters, because it is a source document. The clinical-trial-protocol skill in Anthropic's anthropics/life-sciences GitHub repository defines source documents as original records of clinical findings, observations or activities. Its examples include medical records, progress notes, lab reports, imaging reports, ECG printouts, device interrogation reports and study-specific worksheets. Monitors compare the electronically entered data against these records.

The skill's guidance for Section 10.9 lists the requirements. A source document must be contemporaneous, recorded at the time of the event, and original, the first recording of the information. It must be accurate and complete, and legible. It must be attributable, signed and dated by the person performing or recording the procedure, and traceable to the participant by subject ID.